A Claude request can go through with caching enabled and still cache less than the full prompt, or nothing at all. One cause is eligibility: the final block may not be a valid target for a cache breakpoint, the marker at which a cached prefix ends. The breakpoint then moves silently to the closest earlier block that qualifies, and when none exists no caching takes place. This fallback belongs to automatic caching, which the Messages API enables through a top-level `cache_control` field.